Season's end at a youth soccer league means a pile of files: a slide show for the awards night, a standings workbook with charts, an editable letter to coaches, and a printable fixture report. The league app's developer expects to write four generators.

Anthropic's pre-built Agent Skills, ready-made capabilities that Claude uses automatically when relevant, already match those jobs:

- `pptx` (PowerPoint) creates presentations, edits slides and analyzes presentation content.
- `xlsx` (Excel) creates spreadsheets, analyzes data and generates reports with charts.
- `docx` (Word) creates documents, edits content and formats text.
- `pdf` (PDF) generates formatted PDF documents and reports.

With the Messages API on the Claude API, she lists each Skill's `type` and `skill_id` in `container.skills` and includes the code execution tool, because Skills run in its container. These four document Skills are not available in Claude Code.